Mei-Ling's travel-booking agent has a long list of tools that rarely changes, and the whole list goes out again with every request. She has been shortening descriptions to save tokens.

Prompt caching in the Claude API addresses this repetition. The API stores the prefix of a request, meaning the part up to a cache point that she marks, and reading that prefix again costs far less. Putting `cache_control` on the last tool caches the whole tool list. In Python, with `TOOLS` as her list of tool definitions, it takes one line:

```python
TOOLS[-1]["cache_control"] = {"type": "ephemeral"}
```

Changing any tool definition loses the whole cache, so she should finish her edits and then leave the definitions alone. On Claude Sonnet 5, a cached prefix also has to be at least 1,024 tokens; a shorter one isn't cached, and no error says so.